To see how a contract's terms have shifted from the base agreement through each amendment, a Claude for Legal user runs `/commercial-legal:amendment-history`, which is the Amendment Tracer agent. When a contract issue has to reach the correct approver along with a drafted request, the command is `/commercial-legal:escalation-flagger`, the Escalation Router agent. Anthropic includes both in the `commercial-legal` plugin of `anthropics/claude-for-legal`, where every result counts as a draft for a lawyer's review rather than a legal conclusion.